**The revoke-an-unused-certificate procedure**

Revoke an unused certificate is the procedure to follow, together with an Owner, when nobody can account for a certificate authority (CA) listed on a Claude Enterprise MCP tunnel. It begins by ruling out an old CA that one of the tunnel's installs still serves. When that check doesn't explain the CA, also follow the response for a compromised MCP tunnel. That additional response applies even if the Owner has already revoked the CA.